Sales figures for a food-truck collective are published each week as a chart on its website. To get a written summary from `claude-opus-5-6`, the developer's C# job fetches the picture, writes it to a temp folder, encodes it and cleans up afterwards.

Those steps can go, because an image block in the Claude API C# SDK can point at a web address. The `Source` of an `ImageBlockParam` may be a `UrlImageSource`, and its `Url` property holds the address:

```csharp
new UserMessageParam
{
    Content = new List<ContentBlockParam>
    {
        new ImageBlockParam { Source = new UrlImageSource { Url = "https://example.com/chart.jpg" } },
        new TextBlockParam { Text = "Summarize this week's sales chart." },
    },
}
```

This message goes into `MessageCreateParams.Messages`. For pictures that live elsewhere, the same `Source` property accepts a `Base64ImageSource` (encoded data) or a `FileImageSource` (a Files API id).